**Meaning of the `is_virtual` entry**

`is_virtual` is not a Claude Tag setting, yet it can sit next to real setting names in `updated_fields` of a `ccr_agent_updated` Activity Feed event. It signals that, before your API request, nobody had stored a setting or attached a Claude Tag Bundle there. Two cases produce it. One is a Slack channel that was set up without settings, for example by Claude's first use, a person adding Claude, or the API. The other is a workspace where Claude was never used, unless connecting its Enterprise Grid set it up. The Claude Tag API is a beta for Claude Enterprise organizations only.